A furniture retailer generates product descriptions for thousands of items. Every request carries the same lengthy brand style guide as its standing instructions, and only the item details differ. The developer would like Claude to stop treating that guide as new each time.

A large system prompt shared across many requests is a standard case for prompt caching in the Claude API. The developer puts a breakpoint, which is a `cache_control` marker showing where the cacheable prefix ends, on the last system text block:

```json
"system": [
  {"type": "text", "text": "<large shared prompt>", "cache_control": {"type": "ephemeral"}}
]
```

The style guide takes the place of `<large shared prompt>`, and the item details go in `messages`, which render after `system`. If the request also defines tools, they render before `system`, so this one marker caches the tools and the style guide together.